An agent pinned to US-only inference is not bound to that geography for every session it ever runs. In Claude Managed Agents, one session can be started with `"global"` even though the agent's model configuration says `"us"`. The moment to make that choice is when the session is created, and the mechanism is the per-session override of `inference_geo`. Like the rest of data residency for Managed Agents, it applies to supported models on the Claude API and on Claude Platform on AWS.